# One Buyer Journey Under Five Attribution Models

Attribution decides which marketing touchpoints receive credit for a conversion. The performance-report skill in Anthropic's marketing plugin (GitHub repository anthropics/knowledge-work-plugins) says this matters because buyers typically interact with multiple channels before they convert. The skill covers six common models: last touch, first touch, linear, time decay, position-based (U-shaped) and data-driven. This case walks a hypothetical four-step journey through the first five: a social post, a blog article, an email and a search ad, followed by a purchase.

**Last touch** hands 100% to the search ad. The skill rates it best for understanding final conversion triggers, but it ignores awareness and nurture.

**First touch** hands 100% to the social post. It is best for understanding top-of-funnel effectiveness, but it ignores nurture and conversion drivers.

**Linear** splits credit equally, so each of the four touchpoints gets 25%. Every channel is represented fairly, though the split does not reflect relative impact.

**Time decay** gives more credit the closer a touchpoint is to conversion, so the search ad gets the most and the social post the least. The result is a balanced view that favors recent interactions, and it may undervalue awareness.

**Position-based (U-shaped)** gives 40% to the first touch, 40% to the last and divides 20% among the middle. The social post and search ad get 40% each, and the article and email share the remaining 20%. The model values both discovery and conversion. The skill calls its weighting somewhat arbitrary, yet names it a reasonable middle ground for most B2B companies.